**Who can link**, a setting on the **Settings** tab of a Sign in with Claude OAuth app (beta), can be set to your own Claude Console organization. After you save that choice, the status reads **Active** with no review by Anthropic, and only the organization's members can sign in. They also keep access while a later change to the app is being reviewed. Be careful about widening the audience afterward, because opening the app to other people can block members until Anthropic approves it.